An advisor's longtime clients updated their estate plan, and he suspects that some accounts still carry the old ownership names and the old people listed to inherit them. Checking each account against the plan by hand is slow.

Claude for Financial Advisors, a plugin for Claude Cowork, includes `titling-compare` for this comparison. Titling is the name in which an account is held, and a beneficiary is the party named to receive it. The component compares what a household's estate plan intends against how its accounts are actually titled and beneficiaried, row by row. It returns a comparison table plus categorized mismatches. Claude's part is to compare and present. The advisor judges what to do about each mismatch, since the plugin is not investment, legal, or tax advice.